**Q: What exactly starts and ends a "session" for Chat and Cowork unified in the Claude Enterprise Analytics API these days?**

A new rule was announced on November 20, 2026. Under it, a session begins the first time on a UTC day that Claude does one of three things successfully in the chat: runs a Bash command, creates a file, or edits a file. The session ends when that UTC day ends. For example, if Claude first edits a file at 22:00 UTC, the session closes two hours later.

Not every chat followed this rule right away. The rollout was gradual, existing chats could switch later than new ones, and a chat kept the previous rule until the change reached it. The API did not show which rule a given chat followed.